**Keeping reasoning when handing a conversation to Claude Sonnet 5.6**

Whether earlier reasoning survives a handoff to Claude Sonnet 5.6 depends on which model produced it. Reasoning from Claude Sonnet 5.5, Claude Opus 5 or Claude Opus 5.5 is preserved, while reasoning from Claude Opus 5.6 is not. What carries the reasoning is the thinking blocks in the conversation, and Claude Sonnet 5.6 accepts them from more models than its predecessor does. Support for Claude Opus 5 and Claude Opus 5.5 blocks is the addition, since Claude Sonnet 5.5 is unable to read either.